Where does a customer's browser go when approval of a Linked billing (beta) app is complete? It returns to the developer's product, at an address chosen during registration and bound there to the app's client ID. Registration starts at platform.claude.com/customers/oauth-apps in the Claude Console, with the **Create** button. The address can't be arbitrary, because Claude Platform OAuth has rules it must follow. This return address is called the redirect URI.